**The rainbow on `ultrathink` in the Claude Code prompt**

Typing `ultrathink` in the Claude Code prompt input shows the word in a rainbow gradient, provided that it can raise the turn's effort. The gradient has seven colors: red, orange, yellow, green, blue, indigo and violet. Each has two theme tokens, one following the pattern `rainbow_<color>` and one following `rainbow_<color>_shimmer`. To adjust the violet pair, add both names to a custom theme file in `~/.claude/themes/`:

```json
{
  "name": "Soft rainbow",
  "overrides": {
    "rainbow_violet": "#8b5cf6",
    "rainbow_violet_shimmer": "#c4b5fd"
  }
}
```